During on-call weeks, Ingrid checks a monitoring dashboard, looks up who is free for a call and posts an update to the team chat, all by hand. She has an agent from the Claude Agent SDK workshop and wants it to use her real systems for these steps.

The workshop's tools are mocks that read static JSON, and its list of tools to swap first covers her needs. `get_calendar` can be connected to the Google Calendar API or Microsoft Graph. `query_metrics` can be connected to Datadog, Grafana or CloudWatch. `send_slack_message` can be connected to the Slack Web API, but this applies only if she added that tool herself.

Ingrid swaps a tool by replacing the body of its Python `@tool` function while keeping the name, description and input schema. She begins with `query_metrics`, verifies that it works, and then expands to the others.